**`mcp-client-2026-09-15` in a tunneled Messages API request (Python)**

`mcp-client-2026-09-15` is a beta header that fulfills the requirement for calling Model Context Protocol (MCP) servers through MCP tunnels on Claude Platform, a research preview that reaches servers on a private network. The Messages API needs one such header, and `mcp-client-2026-11-21` or `mcp-client-2025-11-20` would serve in its place. The Python SDK takes the value in `betas`:

```python
client = anthropic.Anthropic()

response = client.beta.messages.create(
    model="claude-opus-5-6",
    max_tokens=1000,
    messages=[{"role": "user", "content": "Search the docs for the deployment steps."}],
    mcp_servers=[
        {
            "type": "url",
            "url": "https://docs.YOUR_TUNNEL_DOMAIN_HERE/mcp",
            "name": "docs",
        }
    ],
    tools=[{"type": "mcp_toolset", "mcp_server_name": "docs"}],
    betas=["mcp-client-2026-09-15"],
)
```